**What Revoke API Key does to a key**

Revoke API Key, the Claude API endpoint at `POST /v1/organizations/api_keys/{api_key_id}/revoke`, has two effects on the key that it targets. First, the key's `status` field becomes `archived`. Second, requests that use the key are refused. Both effects are permanent, because a revocation can't be undone once the key has been turned off.